**Telling the Messages API which workspace owns the tunnel**

Requests that use an MCP tunnel have to be made in the workspace where the tunnel was created. MCP tunnels, a Claude Platform research preview, give Claude a path to private Model Context Protocol (MCP) servers. If your CLI sign-in token or Developer API key already belongs to that workspace, the Messages API accepts it. If your Developer API key is scoped to the whole organization instead, name the tunnel's workspace in the `anthropic-workspace-id` header.